Credentials and addresses for MCP (Model Context Protocol) servers live in different places in Claude Managed Agents. A vault holds the credentials, and the agent definition carries no authentication for the server. The server's name and URL are declared on the agent, through the `mcp_servers` array of the beta TypeScript method `client.beta.agents.create`.

```typescript
const agent = await client.beta.agents.create({
  name: "Ticket Agent",
  model: "claude-opus-5-6",
  // declaration only, no auth here
  mcp_servers: [
    { type: "url", name: "tickets", url: "https://tickets-mcp.example.com/sse" },
  ],
  tools: [{ type: "mcp_toolset", mcp_server_name: "tickets" }],
});
```